A freelancer builds Claude API chatbots for a gym chain and a bakery. Before each command for the bakery, he runs a home-made wrapper that clears his shell variables, because the gym's key is exported in his shell startup file.

From version 2.17.0 of the Anthropic CLI, `ant`, a flag does this for him. A profile is a named set of settings and tokens stored on disk by `ant auth login`. Adding `--profile <name>`, for example `--profile bakery`, makes the request ignore three variables: `ANTHROPIC_API_KEY`, `ANTHROPIC_AUTH_TOKEN` and `ANTHROPIC_BASE_URL`.

The flag is also strict. If the profile doesn't exist or isn't logged in, the request fails, so a mistyped name won't fall back to the gym's key. The exception is a credential passed explicitly through `--api-key-stdin` or `--auth-token-stdin`, in which case that failure doesn't apply.